**`not a country the search provider supports`**

`user_location.country: not a country the search provider supports` ends the message that Claude Managed Agents (beta header `managed-agents-2026-04-01`) returns when the country in a `web_search` entry's `user_location` is unsupported. It is one of three rejections that depend on the search and fetch providers rather than on format rules. The second is a `user_location.timezone` that is not a valid IANA time zone name, of which `America/Los_Angeles` is a valid example. The third is a domain in `allowed_domains` that Anthropic's crawler is not allowed to access.